Tracking a company-wide Claude Enterprise rollout programmatically takes three kinds of data: engagement, adoption and cost. An administrator might chart active users week by week, see which skills and connectors get used, and add cost reports alongside. All three come from the Claude Enterprise Analytics API, and a developer looking up its endpoints goes to https://platform.claude.com/docs/en/api/beta/organization/analytics. A Console Admin API key (`sk-ant-admin01-...`) cannot call these endpoints, so the primary owner must supply an Analytics API key from claude.ai. The API omits Claude Code usage through Amazon Bedrock.